Disagreement has stalled a sprint at a retail-demand-forecasting vendor. One engineer wants to link the company's storage to Anthropic's safeguards program by hand; another wants it in a script. Both options exist for a platform offering Enterprise Frontier Safeguards (EFS) on Claude Platform.

In the Claude Console, the Organization Admin opens the Data retention page (platform.claude.com/data-controls/retention), selects **Organization** at the top, and follows **Connect storage** under **Storage destinations** together with the cloud team. The alternative is the Admin API steps for customer-owned storage, where the bucket is registered with no user profile ID.

Neither route avoids the cloud side: setting up customer-owned storage includes work in the vendor's own cloud account. Whichever they pick, the bucket should be able to receive Safety Cases and Transcripts, which are readable copies of prompts and responses.